**`ANTHROPIC_API_KEY` and `read:claude_tag` in an audit**

`ANTHROPIC_API_KEY` is where the Claude Tag API's SDK samples expect the credential: an Enterprise Admin API key, obtained as part of the API's prerequisites. The Python client is then created with no arguments. For auditing Claude's Slack settings, `read:claude_tag` is the one scope required. The Claude Tag API is a beta for Claude Enterprise organizations only.

```python
import anthropic

# ANTHROPIC_API_KEY holds the Enterprise Admin API key
client = anthropic.Anthropic()
```